**Five mistaken assumptions about Managed Agents scheduled deployments**

A scheduled deployment, in beta for Claude Managed Agents, runs an agent on a recurring cron schedule. The assumptions below are easy to make and all wrong.

*"The agent is already configured, so no opening message is needed."* A deployment must have at least one initial event to begin each session's work. The event is a `user.message` or a `user.define_outcome`. With `ant apply`, the text written under the deployment file's frontmatter serves as the `user.message`.

*"The Claude Console shows no memory store option for my self-hosted environment, so it is unsupported."* Self-hosted deployments can attach memory stores. Only the Console deployment form currently lacks the option, and the API or the SDK does the job.

*"If memory stores work on self-hosted, files and repositories do too."* They do not. The `file` and `github_repository` resources need a cloud environment.

*"On Claude Platform on AWS, I can add the IAM role to my agent later."* The `execution_identity` field, which names the role that each run's session is created as, is settable only while creating the agent and not in the Claude Console. An agent without a role has to be replaced by another agent that has one.

*"Trusting the service for `sts:AssumeRole` is enough."* On Claude Platform on AWS, the trust policy must allow `aws-external-anthropic.amazonaws.com` to call `sts:SetSourceIdentity` as well. The role separately needs permission for `aws-external-anthropic:CreateSession`, `sts:GetWebIdentityToken`, and `sts:TagGetWebIdentityToken`.